**Q: My understanding is that Claude needs the entire database schema pasted into every prompt to write SQL. Our database keeps growing. Is there no way around that?**

There is one. The Claude Cookbook guide "Text to SQL with Claude" (September 23, 2024) states that providing the whole schema in each prompt becomes impractical as databases grow larger and more complex. Its answer is Retrieval Augmented Generation (RAG), a technique that looks up relevant information at query time and adds it to the prompt.

For text to SQL, RAG dynamically retrieves the schema information most relevant to the user's question, and that retrieved portion goes into the prompt in place of the full schema. The guide implements the lookup in Python with a small vector database class built on VoyageAI embedding models.